Whether a person is proposing a change to the Model Context Protocol (MCP) specification, patching an SDK, improving a reference server or working on tooling, one set of rules about AI assistance governs the contribution. What decides the matter is where the repository lives: every repository in the `modelcontextprotocol` GitHub organization, at github.com/modelcontextprotocol, is covered by the MCP AI Contribution Policy.